Checking 50 endpoints can be one Python loop instead of a long series of trips through the model. The same holds for feeding one tool's output into another or for acting only when a condition is met. Training on a great deal of code is what makes this effective, since exposing tools as Python functions lets Claude draw on that skill. The Claude API calls the feature programmatic tool calling; it runs on supported models like Claude Opus 5.6 and requires the code execution tool at `code_execution_20260120` or later.